**Q: My users chat about one long document. Should I cache the document or the chat history?**

You can cache both in the same Claude API request. The multi-turn example in the Claude Cookbook prompt caching tutorial (August 14, 2024) places two cache breakpoints, meaning two text blocks marked with `"cache_control": {"type": "ephemeral"}`. One stays fixed on the system message that holds the book text. The other moves each turn to the latest user message.

With `claude-sonnet-4-5` and Pride and Prejudice, turn 1 of that Python example wrote 187,360 tokens to the cache and read none. Turn 2 read 187,360 tokens from the cache and wrote only 36 more.